**Bulk updates to blog posts and case studies**

Repeating content on a Webflow site, like blog posts and case studies, lives in databases that Webflow calls CMS collections. A user with many such items can have Claude write or update them in bulk, and can also have it create the collections or change their structure first. These content management abilities belong to the Webflow plugin on the Claude marketplace.